The working folder is where Claude reads its inputs and writes its output during a pattern consistency audit in Claude Cowork, an audit that lists existing surfaces using a similar design pattern. To set it up, the user drags the relevant files into one folder, for example a Figma export of the design system, screenshots of surfaces they already know about and the product sitemap. They then point Claude at that folder in Cowork's chat bar, using a location such as `Design-system / Audits / inline-filter`.